**While building our OAuth app we linked a user profile to our own Claude organization, and billing it worked fine. The app's status has changed since, and that same profile now returns `403 linked_billing_required`. Did we break something?**

The profile's link is a likely cause. In linked billing on the Claude API (beta), a user profile is the record of yours that a Claude organization gets connected to. A link between a profile and the organization that owns the app works only while the app's status is **Testing**.

The error itself means that Anthropic has limited your organization to billing customers, so it can't pay for requests. Bill a customer's profile instead of the one tied to your own organization.